**One-page briefing for engineering managers: prefix checks on Claude thinking blocks**

**What it is.** Some Claude models have preserved thinking. When an application sends their earlier thinking blocks back, the request gets a prefix check, which looks for changes to the `system` prompt, the `tools`, or the messages that came before each block.

**Why it isn't only a caching matter.** Teams may assume that editing the start of a conversation has the same consequence as under prompt caching, where the result is a missed cache. The prefix check is stricter: the edit makes the thinking after it invalid.

**Models.** The feature is stable and lists nine models.

| Family | Model IDs |
| --- | --- |
| Fable | `claude-fable-5-2`, `claude-fable-5-1` |
| Mythos | `claude-mythos-5-2`, `claude-mythos-5-1` |
| Opus | `claude-opus-5-6`, `claude-opus-5-5` |
| Sonnet | `claude-sonnet-5-6`, `claude-sonnet-5-5` |
| Haiku | `claude-haiku-5-5` |

**Platforms.** Stable status covers the Claude API and six more platforms. On AWS these are Amazon Bedrock, Amazon Bedrock (bedrock-runtime), and Claude Platform on AWS. On Google Cloud they are Claude Models on Google Cloud (Anthropic managed) and Claude Models on Google Cloud (Google managed). The sixth is Microsoft Foundry.

**Teams you can excuse.** No engineering time is needed where Claude Managed Agents, Claude Code, or claude.ai keeps the conversation history. A team that never calls a preserved-thinking model is also clear. Teams that let the Claude Agent SDK manage history are clear on one condition: the system prompt they supply to the SDK must not change.

**Teams to follow up with.** Anyone whose own code manages history for one of the listed models should confirm that it only appends to a conversation and never edits what was already sent.